`@completion` is the `ant` CLI argument that produces shell completion scripts, in the form `ant @completion <shell>`. The Claude API's command-line tool ships scripts for four shells: bash, zsh, fish and PowerShell. For bash and fish, installation consists of redirecting the generated script into the shell's completion directory.

bash:

```bash
ant @completion bash > /etc/bash_completion.d/ant
```

fish:

```bash
ant @completion fish > ~/.config/fish/completions/ant.fish
```